**Runbook: bringing a new workspace into OpenTelemetry export in the Claude Console**

Use this runbook when a team gets a new workspace and wants its Claude API spans in an existing destination, the entry that tells the API where your observability platform's OTLP endpoint is and how to authenticate.

**Step 1. Look at the destination's Workspaces setting.**

- **All** covers every workspace in the organization, the Default Workspace and later-created workspaces included. The new workspace is already covered.
- **All except** behaves like **All** minus the workspaces selected, so the new one is covered unless it was selected for exclusion.
- **Selected** covers only the chosen workspaces. The new one has to be added.

**Step 2. Add the workspace if needed.** There are two routes on the OpenTelemetry settings page.

- An organization admin leaves the **Workspace** filter on **All**, clicks the destination, edits its **Workspaces** section, and clicks **Save**.
- Someone who holds both the developer role in the organization and the Workspace Admin role in the new workspace sets the **Workspace** filter to that workspace and opens **More actions** in the destination's row. This route adds the workspace to a **Selected** destination or removes it. Claude Platform on AWS has no Workspace Admin role in the Console, so the IAM policy decides who may do it there.

**Step 3. Produce a span.** Select the workspace and send a Messages API request in playground. A request from your application or a new Managed Agents session in that workspace also works.

**Step 4. Confirm delivery.** The **Delivery** column should show **Healthy**, which can take about a minute. For **Failing**, hover over the column to read the last error. Then filter on `service.name` = `claude-platform` in your observability platform.